**Troubleshooting: a shared Claude chat appears in search results**

*Applies to:* chats shared with a public link on Claude's Free, Pro, Max, or Ultra plan. A public link lets anyone who has it view a snapshot of the chat.

*Symptom:* You search the web and find one of your shared Claude chats among the results.

*Step 1: Turn off sharing.* Open the chat's "Share" menu and set it to Private, or go to Settings > Privacy and find the chat under Shared chats. The link stops working immediately, so no one can click the result and read the conversation.

*Step 2: Expect a delay in the listing.* The result itself may linger. Search engines remove dead pages, and pages marked "noindex" (an instruction not to show them in results), when they recrawl on their own schedule, and that can take some time.

*Step 3: Speed up Google.* Google's Remove outdated content tool can shorten the wait for Google's results.

*Step 4: Look for copies elsewhere.* Turning sharing off only disables the link on claude.ai. It cannot delete screenshots, copies, or archives that someone already made. While the link was live, any viewer could copy, screenshot, or repost the chat, and third-party archive or scraping services may have stored their own version. The noindex instruction on Claude's shared page does not govern those versions. If a third-party site holds a copy, contact that site directly.